A university's lecture-capture developer, Anaïs, has two requests from faculty. They want small preview images of whoever is presenting, and they want the slides pulled out of each online lecture. She needs to know whether the camera feed and the shared desktop arrive in different formats.

They arrive in the same three formats. The `zoom-rtms` skill in the partner-built Zoom plugin for Claude says that Zoom Realtime Media Streams (RTMS) delivers both video and screen share as H.264, JPG, or PNG. The two media types differ in what they are suited to. Video is listed for recording, AI vision, thumbnails, and active participant selection. Screen share is listed for content capture and slide extraction.

Anaïs takes the preview images from the video stream, since thumbnails are a video use case, and takes the slides from the screen share stream.